The OpenSanctions feed of state Medicaid exclusion lists, which the fraud-detection skill in Anthropic's healthcare repository uses for detector D3, is licensed CC-BY-NC, meaning non-commercial use. Because of that license, the skill's REFERENCE-DATA.md says a production deployment should obtain the underlying state lists directly from each state's OIG or Medicaid Integrity page. It also points to an index of exclusion sources that ProviderTrust maintains at https://www.providertrust.com/exclusion-sources/.